**Calling a server behind an MCP tunnel from the Messages API**

Once an MCP tunnel on Claude Platform (research preview) is active, a Messages API request can use the private Model Context Protocol (MCP) servers behind it. The request lists the server's tunnel URL in `mcp_servers`, just as for any other remote MCP server. The feature that handles this is the MCP connector. This Python SDK example uses its `mcp-client-2025-11-20` beta:

```python
client = anthropic.Anthropic()

response = client.beta.messages.create(
    model="claude-opus-5-6",
    max_tokens=1000,
    messages=[{"role": "user", "content": "Say hello through the tunnel."}],
    mcp_servers=[
        {
            "type": "url",
            "url": "https://echo.YOUR_TUNNEL_DOMAIN_HERE/mcp",
            "name": "echo",
        }
    ],
    tools=[{"type": "mcp_toolset", "mcp_server_name": "echo"}],
    betas=["mcp-client-2025-11-20"],
)

print(response)
```